# Feature request, declined: a conversation browser backed by message threads

**Request.** Our support team wants an admin screen that lists past Claude chats, opens them and removes old ones. The suggestion was to read them from message threads, the beta feature of the Claude Messages API that our chat service uses to avoid resending history.

**Decision.** The screen will read from our database. Message threads can't back it, for the reasons below.

No API exists to list, read or delete a message thread. The endpoints mentioned in the ticket belong to session threads, which sit inside a Managed Agents session. Those share the word "thread" but are a separate feature, and our service doesn't use them. Message threads are found only on the Messages API.

Lifetime rules the idea out as well. Five minutes after its last request, a message thread expires, although every response that the API stores resets the window. Deletion by the API follows no more than 1 hour after last use. Yesterday's chat is therefore already gone from the server, and no cleanup job is needed for it on our side.

Even a live thread would be an unreliable record. Storage is best-effort, and responses carry no indication of whether a turn was stored. The application is meant to be the source of truth.

**What we already have.** The chat service writes every message to our database, both user turns and Claude's replies. It needs that copy for replay: when the API can't continue a thread, the service sends the whole conversation again in a new create request. The admin screen can list, display and delete rows from that same table.